**Our older build tool labels requests with `charset=windows-1252`. Will the Plugins API take that for uploads or archive validation?**

No. On an upload or a `validate_archive` request, the Claude Enterprise Plugins API checks the charset named in the request's `Content-Type` header and accepts three:

- UTF-8
- ISO-8859-1
- US-ASCII

Naming any other charset, `windows-1252` included, returns 400 with the error code `unsupported_charset` in `error.details.error_code`. You have two ways to fix the tool. Configure it to name one of the three accepted charsets, or have it leave the charset off the header, because a request with no charset is accepted too.